### Giving one specialist agent its own set of sites

*In my multiagent Claude Managed Agents session the coordinator allows `docs.example.com`. I gave a roster agent `allowed_domains` of `arxiv.org`, expecting its list to override. Does it?*

It doesn't override anything. A roster agent (one that the coordinator can call) is bound at once by its own lists, by those of every agent that called it, and by the coordinator's current lists. The `allowed_domains` lists intersect and the `blocked_domains` lists union, so a roster agent can narrow web access but never widen it.

Your two allow-lists share nothing. The tool stays available, yet every call fails with `url_not_allowed`, and the tool description tells the model so. Add `arxiv.org` to the coordinator's list, so that the roster agent's allow-list sits inside the coordinator's.